**Finding out when an outside login provider was connected**

Priya runs platform engineering at a logistics company. She notices that an outside identity provider she doesn't recognize is registered with her Anthropic organization, and she wants the record of its arrival.

The Claude API's compliance activities endpoint, `GET /v1/compliance/activities`, has that record. Creating an OIDC federation issuer registers an external identity provider that federation rules can trust for workload authentication. The feed logs this as `platform_federation_issuer_created` (object `PlatformFederationIssuerCreated`).

```
GET /v1/compliance/activities?activity_types[]=platform_federation_issuer_created
```

Each matching activity has an `actor` and these fields:

- `federation_issuer_id`: the created issuer's tagged ID, such as "fdis_...".
- `issuer_url`: the URL of the external OIDC identity provider that was registered.
- `jwks_source`: how the issuer's token-signing keys are obtained.

Priya looks for the unfamiliar address in `issuer_url`. A page can hold fewer than `limit` activities while `has_more` is `true`, so she keeps paging until `has_more` is `false`.